`expires_at` is a read-only String in the `auto_raise` block of `anthropic_beta_spend_limit`, a resource in the Anthropic Terraform provider. The `auto_raise` block describes an automatic raise on a Claude Enterprise member's per-user spend limit, and `expires_at` is the RFC 3339 datetime at which that raise expires, namely the start of the limit's next period. The value can be in the past, because the limit keeps the raised amount until Anthropic reverts it some time later.